**Ran `claude --teleport` with no ID and the picker says `Couldn't load cloud sessions`. A coworker sees `Error loading Claude Code sessions`. Same problem?**

It can be. When you run `claude --teleport` without a session ID, Claude Code opens a session picker, and that picker can show `Couldn't load cloud sessions` if you lack a valid claude.ai sign-in. That happens with an API key, a Console sign-in, or stale stored account details. Before Claude Code v2.1.328, the message read `Couldn't load Claude Code sessions` or `Error loading Claude Code sessions`, which matches your coworker's wording.

In either case, run `claude auth login` in the shell, or `/login` inside a running session, sign in with a claude.ai account, and retry.